**Q: We merged a batch of new plugins into claude-plugins-community and now owner-liveness-sweep shows `unbaselined` findings, plus some `baseline_orphans`. I'm guessing that's expected and nothing is broken?**

Your guess holds. Both are info-level findings in the `owner-liveness-sweep` action of anthropics/claude-plugins-community, and both concern the baseline, the file `.github/owner-baseline.json` that records each owner's GitHub account id.

An `unbaselined` finding is a live owner who isn't in the baseline yet, which is normal after new entries merge. A `baseline_orphans` finding points the other way: the baseline still lists owners whose entries have left the corpus. Running the sweep in `refresh` mode handles both, folding in the unbaselined owners and pruning the orphans.